**Invalid enum value errors in the TRES MCP GraphQL API**

An invalid enum value error means that a wrong value was given for a setting, according to the tres-settings-management skill in the TRES Finance plugin for Claude Code. An enum is a type limited to a fixed set of values. The skill's resolution is to use `introspect`, the MCP tool for schema discovery, on the enum type in order to show the valid options.